**Q: Our Python self-hosted worker ran happily without `unzip` installed. We're porting it to TypeScript, so I assume the host needs nothing new beyond Node?**

It needs a bit more. For self-hosted Claude Managed Agents (beta), the TypeScript SDK worker requires `unzip` and `tar` on the `PATH`, along with Node.js 22 or later. Your earlier setup got by because the Python SDK extracts archives with its standard library and needs no additional binaries. The Go SDK works the same way.

Two things hold in any language. The host must be Linux or macOS with `/bin/bash` at exactly that path, and memory stores add host requirements of their own if you use them.